A hotel-booking assistant written in Go returns 403 on its first request from a freshly created Google Cloud project. The developer has reread the request body several times and found nothing wrong with it.

The service calls Claude Models on Google Cloud (Anthropic managed), the Anthropic-operated Claude API reached through a Google Cloud project. On this platform a 403 can come from Google, so two project-level checks come first:

1. Confirm that `claude.googleapis.com` is enabled on the project.
2. Confirm that the caller has `roles/claude.user` or `roles/claude.admin`.

The route matters for the second check. Organization-level routes, whose paths start with `/v1/organizations/`, need `roles/claude.admin`. A caller holding only `roles/claude.user` can make ordinary model calls and still be refused on those paths. If the service is enabled and the role is right, the developer moves on to the Claude API's general causes of 403 Forbidden.